Changing a single setting in a Legal Builder Hub profile does not require going through the plugin's full cold-start interview again. A user who wants to alter the practice profile, the installed starter pack of community legal skills, or the registries being watched can make that one change through a guided process. In this Claude marketplace plugin, the skill that offers the guided change is called customize.